**Which attribute answers your question? A guide to `anthropic_beta_environment`**

The `anthropic_beta_environment` data source of the Anthropic Terraform provider (public beta) returns read-only information about an environment. Each question below points to the attribute to read.

**Has the environment been archived?** Check `archived_at`. It is null for an environment that is not archived, and otherwise it holds an RFC 3339 timestamp. For the creation time or the last update, read `created_at` or `updated_at`, which are strings in the same format.

**How is it labelled?** Use `name` for the human-readable name. Use `description` for the text that a user provided, and expect null when none is set. Use `metadata`, a Map of String, for user-provided key-value pairs.

**Which network policy does a cloud environment use?** Look under `config.cloud.networking`, which has the policy types `limited` and `unrestricted`. The nested schema for `unrestricted` lists no attributes.

**Which domains can the container reach under a limited policy?** Read `allowed_hosts`, a List of String in `config.cloud.networking.limited`, together with the two Booleans in that block, `allow_mcp_servers` and `allow_package_managers`.

**What does a cloud environment install?** Pick the list in `config.cloud.packages` that matches the ecosystem. Each of the six is a List of String.

| Packages | Attribute |
|---|---|
| Python | `pip` |
| Node.js | `npm` |
| Go | `go` |
| Ruby | `gem` |
| Rust | `cargo` |
| Ubuntu/Debian | `apt` |

The same block has a `type` string for the package configuration type, and "packages" is its only available value.